Five gaps need an owner on your team before you run Claude Managed Agents (beta) in sandboxes you host. Someone has to act on a suspected leak of the environment service key, check the worker build, and separate tool executions inside the sandbox. Someone also has to keep code on the worker's host away from custom tools, since a permission policy governs only the model's tool call, and handle retention of session content that reaches the worker. Together these are the five tasks Anthropic cannot perform under the security model for self-hosted sandboxes.